For the wait tool, declared in the Claude API with the `type` `wait_20261101` as part of async tools, the list of usable optional properties has one item out of six. That item is `cache_control`, which sets a prompt-cache breakpoint:

```json
"cache_control": { "type": "ephemeral" }
```

The remaining five are refused. Adding `defer_loading`, `strict`, `allowed_callers`, `input_examples` or `eager_input_streaming` to the wait tool's definition results in a 400 error.